**`hold_key`, `key`, and `type` are checked at construction**

`hold_key`, `key`, and `type` are the keyboard tools of `BetaAbstractComputerToolset20260801`, the beta computer toolset class in the Claude Python and TypeScript SDKs. Implementing any one of them makes the constructor raise a configuration error unless you pass a `confirm` callable or turn those tools off with `configs`. Overriding `execute` counts as implementing all three. This Python call takes the first route, where `MyDesktop` is your subclass, `display` is your desktop wrapper, and `ask_user()` is your function that asks a person:

```python
desktop = MyDesktop(
    display,
    confirm=lambda context: ask_user(f'Allow the "{context.member}" tool?'),
)
```